**Why was my autoloader getting asked for a class called "string" whenever I hydrated a structured output in PHP?**

That came from how `fromArray()` on a `StructuredOutputModel` worked in the Anthropic PHP SDK (anthropic-sdk-php) before version 1.21.0. The method looked up the class of every property that had a value, so PHP's autoloaders were asked for built-in type names such as `string`. Version 1.21.0, released on 2026-12-14, changed this as a performance improvement in the helpers: `fromArray()` began looking up a property's class only when that property's value is an array. Once you move to 1.21.0 or later, properties with non-array values stop triggering those lookups in `fromArray()`.